# Worked Example: Moving a Memory-Backed Agent from Cloud to Self-Hosted

A support agent built on Claude Managed Agents runs in a cloud environment and uses three memory stores, which are collections of files that hold lasting memories for the agent. The team now wants the same sessions to run in sandboxes on its own Linux servers. This example separates the code that stays put from the work that is new.

**Unchanged: session creation.** The three stores are still listed in `resources` when the session is created (the field is `Resources` in the C# and Go SDKs). The ceiling is also identical: up to 8 memory stores on one session, so three leaves room. The feature is in beta on the Claude API, under the beta header `managed-agents-2026-04-01`.

**Changed: who puts the files in place.** In the cloud, Anthropic's infrastructure materialized each store. After the move, the team's worker, the process that claims work items and runs sessions, takes over. It downloads every attached store into the sandbox and syncs the agent's edits back.

**New task 1: confirm the worker can mount stores.** That means `ant` CLI 1.33.0 or later, or `EnvironmentWorker` from the Python, TypeScript, or Go SDK. This team starts the worker from its own launcher code, so the launcher must forward the work item's secret to the worker.

**New task 2: give the worker a parent directory.** Before the worker starts, `/mnt/memory` has to exist and be writable by the user the worker runs as:

```bash
sudo mkdir -p /mnt/memory && sudo chown "$USER" /mnt/memory
```

That command suits these Linux servers. A teammate testing on a Mac must skip it, because macOS requires a separate setup.